**Which model is running when my Claude Code hook fires? And what about inside subagents?**

Read the `model` field in the hook's JSON input. It contains the ID of the model in use, with values such as `"claude-opus-4-8"` or `"claude-opus-4-6[1m]"`. When the hook fires inside a subagent, the field gives the subagent's model, so a log built on it attributes each call to the model of the agent that made it.

You need Claude Code v2.1.345 or later for this. On those versions `model` is present for events such as `PreToolUse`, `PostToolUse`, `PermissionRequest`, `Stop` and `SubagentStop`.